`service_tier="standard_only"` confines a Claude Messages API request to standard tier capacity, the default best-effort level of service. It is useful to an organization with an existing Priority Tier commitment (prioritized input and output tokens per minute, part of the legacy service tiers feature and no longer sold) that doesn't want a particular request to consume that commitment. With the Anthropic Python SDK:

```python
client = anthropic.Anthropic()

message = client.messages.create(
    model="claude-opus-4-8",
    max_tokens=1024,
    messages=[{"role": "user", "content": "Tag this ticket."}],
    service_tier="standard_only",
)
```

Requests that omit the parameter get `"auto"`, which does use Priority Tier capacity when available.